`output_config.format` has different spellings across SDK languages, which matters when replacing `output_format` in code moving from Claude Opus 4.5 or earlier to Claude Fable 5.2:

| Language | Name |
| --- | --- |
| Ruby | `output_config.format_` |
| Java, PHP | `outputConfig.format` |
| C#, Go | `OutputConfig.Format` |

One exception applies. An organization that uses customer-managed encryption keys sends neither `output_format` nor `output_config.format` to Claude Fable 5.2, and validates the JSON in its own code.